**Q:** What measurable change did Sourcegraph see after making Claude 3 Sonnet the default for Cody's free users?

**A:** Code insert rate rose by approximately 75 percent. That measure concerns how much code users take from the suggestions of Cody, Sourcegraph's AI coding assistant, and insert directly into their files. After Sourcegraph rolled out Claude 3 Sonnet as the default model for Cody Free users, Anthropic's case study on Sourcegraph reported that users were taking almost twice as much code from Cody's suggestions and inserting it this way. The case study read the change as an indication of increased code quality.